A touring musician named Jonah is on a train with only his iPhone and wants to close his Claude account.

He can do it in Claude for iOS:

1. Open the Claude app and tap "Settings."
2. Find the Account section and tap "Profile."
3. Tap "Delete account."
4. Tap "Delete" to confirm.

The deletion is permanent. Jonah will lose access to his conversations, projects and other saved data, and the account can't be recovered. If he wants to keep any lyric drafts, he should wait and export his data on web or desktop first. A Pro or Max subscriber must cancel and wait for the subscription to lapse before deleting, and some accounts require contacting support, which is noted in account settings.